**I'm new to Node. What do I install for the Zoom plugin's Express webhook example, and what port and path does it use?**

The basic webhook server example in the Zoom plugin (from Anthropic's knowledge-work-plugins repository) installs three packages:

```bash
npm install express body-parser crypto
```

The server parses incoming JSON bodies with `app.use(express.json())`, receives Zoom's events on a `POST /webhook` endpoint and listens on port 3000. Reduced to its outline, it looks like this:

```javascript
const express = require('express');
const crypto = require('crypto');
const app = express();

app.use(express.json());

app.post('/webhook', (req, res) => {
  const { event, payload } = req.body;
  // validation, signature check and event handling go here
  res.status(200).send();
});

app.listen(3000, () => {
  console.log('Webhook server running on port 3000');
});
```